**Whose balance should you look at?**

Start by asking which Claude organization is being charged for the request. A company can be on both sides: it may run an app that charges its customers, and it may also have linked a different company's app that charges it. In the first role, the customer's organization supplies the credit that can pay. In the second, the company's own organization does. That rule comes with Linked billing, the Claude Platform OAuth beta that lets an app bill Claude API usage to a linked organization.